The Long-Horizon Coding Agent Demo (the archived repository anthropics/riv2025-long-horizon-coding-agent-demo) lists five prerequisites: an AWS account with Bedrock AgentCore access, a GitHub repository with Actions enabled, Docker installed locally, the AWS CLI and CDK configured, and the `agentcore` CLI installed:

```bash
pip install bedrock-agentcore
```

According to the README, the `agentcore launch/push/build` subcommands are broken, and the repository's `make` targets should be used in their place.